When building a new app on Claude in Amazon Bedrock, one early decision is which web address, or endpoint, the code will call. There are two to pick from. AWS recommends one of them for most new apps, and certain Claude models can be reached only through it. That endpoint is bedrock-runtime, so a developer should look at it first. The other option is called bedrock-mantle.